**Incident review: the alert that blamed an administrator**

*Summary.* Our monitor reads Security posture results from the Claude Compliance API (`GET /v1/compliance/organizations/{organization_id}/security_posture`) and compares each response with the previous one. On Tuesday it found one control whose result differed and sent the message "a setting was modified." The administrators had modified nothing.

*First theory, rejected.* An engineer suspected that the monitor's own requests had cancelled the control's attestation. That cannot happen, because a call to this endpoint ends no attestation.

*What we had overlooked.* Results can move while every setting stays as it was. An end date can come, or Anthropic can change a recommended value. Wording matters too. The control carried an accepted risk, which the response rates as `passed` while it is in effect (statuses `failed_check_accepted_risk` and `attested_accepted_risk`). If Anthropic rewords a control's current value, an accepted risk on that value is not in effect.

*Finding.* The `current_value` text differed between the two responses. With no setting edited, we concluded that Anthropic had reworded the value and that the accepted risk on it no longer applied.

*Actions.*

1. The alert now says "result changed" and makes no claim about who or what caused it.
2. It prints `status`, `rating`, `current_value`, `desired_state` and `attestation` from both responses.
3. It prints both `evaluated_at` values. Each is the time of the call, when the endpoint evaluated every control, so the pair shows when each of the two results was produced.
4. The on-call notes list end dates, changed recommended values and reworded current values as causes to check before contacting an administrator.